A construction firm's site assistant has grown in two awkward directions. Its internal catalog now holds thousands of functions for permits, equipment and crews. Meanwhile, a scheduling vendor exposes its service through a remote Model Context Protocol (MCP) server, and nobody wants to write the connecting software.

Claude Platform has a separate answer for each problem. The tool search tool (`tool_search`) lets Claude work with thousands of tools by discovering and loading them on demand, which fits the catalog. The MCP connector connects to remote MCP servers from the Messages API without a separate MCP client, which fits the vendor.

Both belong to the server tools, the group that runs on Anthropic's infrastructure with no handler code in the application. The functions the firm defines itself remain client tools, so its application still runs those calls.